**What `write:claude_tag` does and doesn't allow**

`write:claude_tag` is the Enterprise Admin API key scope that permits `POST` and `DELETE` requests in the Claude Tag API, which is in beta for Claude Enterprise organizations. It does not include read access: `GET` endpoints require the separate `read:claude_tag` scope. A key limited to `write:claude_tag` can still see the result of its own work, because the response to a change holds the changed resource.